Major releases of `Anthropic`, the official C# SDK package for the Claude API, are rare, and the decision belongs to maintainers. A contributor whose change is small but technically breaking is told to explain the compatibility impact in the pull request rather than trigger such a release. In the `anthropic-sdk-csharp` repository, release-please cuts that major version, or a minor one for the pre-1.0 platform packages, when a commit carries either of two markers: `!` or a `BREAKING CHANGE:` footer.